Someone asks you to put a ceiling on each member's Claude spend, and someone else wants Claude's Slack settings changed. Neither request is met by labeling claude.ai projects with codes like `CC-4410`, which is what the Claude Enterprise project tags beta does for reporting. The per-member ceiling goes through the Spend Limits API. The Slack change, which is unrelated to project tags, goes through the Claude Tag API.